Aiko runs a small team that prepares travel itineraries with an agent. She wants to see how heavily each session relies on tools that run on the server, and one session shows no such count at all.

In the Claude Managed Agents beta Sessions API, the field she needs is `server_tool_use` inside `BetaManagedAgentsSessionUsage`. It reports cumulative server-executed tool usage across all turns of the session. Its value is either null or a `BetaManagedAgentsServerToolUsage` object, which counts server-executed tool invocations broken down by tool.

The field is optional, and it is absent until server-tool tracking is available for the session. Aiko therefore does not read a missing value as proof that no tools ran, and her summary marks those sessions as not yet tracked.